Omar, a consultant, wants to rerun every task under every setting from the Claude Cookbooks latency cookbook and goes looking for a single command that does it.

He won't find one, because no script in the `desk_agent` package runs a full sweep. The closest thing is `run_task()` in the latency notebook, which follows the same rules as the loop the cookbook's authors ran to produce their results.

There is one exception in those rules that he should note when comparing numbers. The notebook's `run_task()` ends a task when it reaches `TIME_LIMIT`, and the authors' own loop didn't have that limit. A slow attempt that `run_task()` stops at the limit would not have been stopped for time in the authors' runs.